An IP specialist at a US apparel company learns that a copycat jacket is made in one country and sold in several others. She asks whether an assessment framed around US law will also cover the defenses the seller could raise abroad. Under the infringement-triage skill in the ip-legal plugin of Anthropic's claude-for-legal repository, it will not. The skill does not evaluate jurisdiction-specific defenses outside the triage's jurisdiction scope.

That scope is gathered at intake and recorded in the memo's Jurisdiction line, whose template options are US federal (with the specific circuit), state or foreign. When the facts cross borders, as hers do, the skill tells Claude to flag that foreign-law analysis is required. She receives flags for the jurisdiction in scope, plus notice that the foreign defenses still need separate analysis.